**How long does a Claude Managed Agents transcript stick around? I finished a test session and never cleaned anything up.**

It persists until you delete it. In Claude Managed Agents (beta), a session is a stateful resource, so the transcript from your test remains after the agent has finished its work. Removing it is an action that you take yourself.

This is tied to the feature's status for zero data retention (ZDR): Claude Managed Agents is not eligible for ZDR. There is one exception, which is self-hosted Managed Agents under Legacy ZDR. Both parts of that exception matter, since it covers the self-hosted case and only under Legacy ZDR. Outside it, Managed Agents remains ineligible.